**hipaa-default and the machine's record of a login**

`hipaa-default`, the Claude Code mod (hooks-based plugin) for organizations under HIPAA, is seated once a session knows its organization is under HIPAA. It does not always wait for the organization's answer. Until that answer comes, this machine's record of the same login under HIPAA counts as knowing, which is enough to seat the mod. When the record is what seated it, the mod stays in place until that login's own answer comes without the HIPAA mark.